Model IDs, aliases and pinned snapshots are the three parts of Claude Platform model naming that the "Model IDs and versioning" page explains. A developer who knows an ID such as `claude-fable-5`, the Claude API identifier for Claude Fable 5, and wants to understand how IDs relate to aliases and pinned snapshots will find how each one works at platform.claude.com/docs/en/about-claude/models/model-ids-and-versions.